**Q: I'm new to the terminal. Claude Code says its temp directory "is not readable" and quits. What do I type?**

On macOS and Linux, Claude Code uses a private temp directory named `claude-<uid>`. This error means the directory's mode (its permissions) may have been altered, or a component of the path denies search. Claude Code refuses to use it and exits with code 1. Restore the permissions by running `chmod 0700` on the directory the message names. If the message names `/tmp/claude-501`, type:

```bash
chmod 0700 /tmp/claude-501
claude
```

Removing the named directory and starting Claude Code again also works. A third option is to set the `CLAUDE_CODE_TMPDIR` environment variable to a directory you control and leave the refused path alone.